**What is the `brand-guidelines` skill for, and when is Claude supposed to reach for it?**

`brand-guidelines` is the second example skill in Anthropic's November 19, 2025 article "How to create Skills". It applies Anthropic's official brand colors and typography to any sort of artifact that may benefit from having Anthropic's look-and-feel. A skill's description field determines when the skill activates, and this one states its trigger in a single sentence: "Use it when brand colors or style guidelines, visual formatting, or company design standards apply." The body of the skill opens under the heading "Anthropic Brand Styling" and sets out the colors and fonts themselves.